**How to add a value to a project tag key with the Claude API (beta)**

In the Claude API's beta organization endpoints for Apps, each project tag key has a list of values. These steps add a value to that list and confirm its state. All of them identify the key by `project_tag_key_id` in the path.

**1. Look up the key.** Call Get Project Tag Key:

```
GET /v1/organizations/apps/project_tag_keys/{project_tag_key_id}
```

This endpoint retrieves archived keys as well as unarchived ones, so getting a key back does not in itself show that the key is unarchived.

**2. See what the list already holds.** Call List Project Tag Values:

```
GET /v1/organizations/apps/project_tag_keys/{project_tag_key_id}/values
```

Results are ordered by each value's lower-case form, which means a value starting with a capital letter is sorted as if it were written in lower case.

**3. Add the value.** Send a POST to the same path, which is the Add Project Tag Value endpoint:

```
POST /v1/organizations/apps/project_tag_keys/{project_tag_key_id}/values
```

If the value is already on the list, the endpoint hands it back unchanged.

**4. Check `archived_at` in the response.** Adding a value that is on the list but archived does not restore it; the value stays archived. A response containing the value therefore does not prove that the value is unarchived, and the `archived_at` field is the thing to inspect before treating the addition as complete.